`edit_tool_count`, `multi_edit_tool_count`, `notebook_edit_tool_count` and `write_tool_count` are fields of `cowork_metrics` in the Claude API's List User Activity response (`GET /v1/organizations/analytics/users`). They count successful calls to the Edit, MultiEdit, NotebookEdit and Write tools, respectively, in Cowork sessions. Each is typed `number or null` and is null while the file-edit metrics are not enabled for the organization. The endpoint is available to organizations on a Claude Enterprise plan and needs an API key with the `read:analytics` scope.